`egress.clusterCIDRs` is a list, in the values file of the `cma-sandboxes` Helm chart for Claude Managed Agents (beta), of your addresses that sandboxes must not reach. Private ranges are already blocked by the chart, so the list is for your other addresses, such as the cluster's Kubernetes API endpoint. Beside it, `egress.cmaServer.public: true` says the Claude API has a public address.

```yaml
egress:
  clusterCIDRs:
    - 203.0.113.10/32     # your cluster's Kubernetes API endpoint
  cmaServer:
    public: true
```

The install guide on GitHub explains when `egress.clusterIsPrivate: true` takes the list's place.